To get a machine ready for contributing code, with dependencies in place and automated checks running before each commit, begin with `python -m venv .venv`. Activate that virtual environment with `source .venv/bin/activate` on Unix or `.venv\Scripts\activate` on Windows, then run two install commands, the first for development dependencies and the second for the pre-commit hooks:

```bash
pip install -r dev-requirements.txt
pre-commit install
```

This three-step sequence is the Development Setup that Anthropic's Computer Use Demo describes in `computer-use-demo/CONTRIBUTING.md` of `anthropics/claude-quickstarts`.